Claude Cowork is the surface of Claude Desktop meant for work that people would rather hand off. In Anthropic's June 22, 2026 description, Claude researches across approved sources, works with the files already on the device, and builds the deliverable. It surfaces the results when it is done.